Claude Fable 5.1 and Claude Opus 5.5 were compared, each at its default effort, on Anthropic's SWE-bench Pro subset, whose scores are not comparable to the public leaderboard. Fable 5.1 at `high` solved 92.3% of tasks in a single run, for $1.19 USD per solved task. Opus 5.5 at `medium` solved 92.8% for $0.22 USD, about a fifth as much. The scores matched within run-to-run noise, and both models largely saturate that subset.